Two subsidiaries of a ski-resort group use Claude in different ways. The booking team calls the Claude API from a Claude Console organization, while the corporate office runs on a Claude Enterprise plan. A shared developer wants one script that catalogs the Claude add-ons on both sides.

The Plugins API does this kind of cataloging: it inventories and manages an organization's plugins. It will work for only one of the two subsidiaries, because it is available to Claude Enterprise organizations only. Claude Platform (Claude Console) organizations, such as the booking team's, cannot use it.

One more condition applies to the corporate office. Organizations with HIPAA readiness enabled don't have access to the Plugins API either. If that is not enabled, the office's primary owner can create an Enterprise Admin API key with the `read:plugins` scope, and the script can call `GET /v1/organizations/plugins`.